Claude's inline visuals, the diagrams, charts and tools that Claude draws as part of a chat response, work on claude.ai on the web and in the Claude desktop apps. All plans have the feature while it is in beta. It does not work on mobile yet, so a student who wants Claude to draw a concept mid-answer needs the web or desktop version.